Get Session Thread (Amazon Bedrock), in the Claude API's beta Managed Agents interface, shows three kinds of ID in its example response, each with its own prefix. The thread's `id` begins with `sthr_`, the `session_id` begins with `sesn_`, and the `id` inside the `agent` object begins with `agent_`.

```json
{
  "id": "sthr_011CZkZVWa6oJjw1rgXZpnBt",
  "agent": { "id": "agent_011CZkYqphY8vELVzwCUpqiQ" },
  "session_id": "sesn_011CZkZAtmR3yMPDzynEDxu7"
}
```

Other fields are omitted from this excerpt.